**Q: I'm new to this. What do I need in place before the NumbersGame Ramp plugin will work in Claude?**

The NumbersGame Ramp listing gives two requirements. First, you need a Numbers Game account with the Ramp integration switched on. Second, you need a Ramp business connected to a company. The plugin is aimed at accounting firms, and it uses one Ramp entity per company, with a single Numbers Game login covering every client business the firm connects. Each client's Ramp admin approves read-only access on Ramp's own consent screen. With those pieces set, the firm can read the client's Ramp business in Claude next to its QuickBooks Online or Xero books.